**Timeline: one meeting cycle of the MCP Financial Services Interest Group**

Each meeting of the Financial Services Interest Group (FSIG), a Model Context Protocol (MCP) community group, involves a calendar entry, a Discord thread and a GitHub discussion. The table shows when each one matters.

| When | What happens | Where |
| - | - | - |
| Seven or more days ahead | The calendar entry is published | Calendar |
| Ahead of the meeting | Facilitators invite agenda suggestions, and anyone can reply with topics or questions | A thread in `#financial-services-ig` on the MCP Contributors Discord |
| Before the meeting | The agenda, or a link to it, is posted | GitHub Discussions, Meeting Notes category |
| During the meeting | Open discussion, with the Code of Conduct and Antitrust Policy in force | The call, open to all |
| Within 48 hours | Notes are published | The same GitHub discussion that holds the agenda |

Facilitators are the people who lead the group. Their practice of gathering agenda items on Discord first follows the approaches of two other MCP Interest Groups, the Security IG and the Authorization IG. MCP meeting governance requires the agenda post and the 48-hour publication of notes.

The agenda that comes out of this process is lightweight and driven by the community, and it assigns no fixed time to items. Certain prompts may return from meeting to meeting: introductions and ways to get involved, shared problems, existing approaches that use MCP primitives, relevant work in Working Groups and Interest Groups, and follow-ups.